A systems administrator at a university keeps a spreadsheet that matches machine-generated identifiers to descriptions such as "library catalog" and "room booking". Without it, nobody remembers which Anthropic-assigned hostname serves which group of MCP (Model Context Protocol) servers.

The Claude API's Create Tunnel endpoint, `POST /v1/tunnels`, lets the label live on the tunnel itself. Its only body parameter is `display_name`, an optional string or null that gives the tunnel a human-readable name. When a string is sent, it must be 1 to 255 characters long, so an empty string is outside the allowed range. The request body is small:

```json
{
  "display_name": "Library catalog"
}
```

The name does not choose the hostname, which Anthropic assigns and returns as `domain`. The endpoint is part of the Tunnels API, a research preview that requires `anthropic-beta: mcp-tunnels-2026-06-22` and may change without a deprecation period.